**New members start here** is a marking on the Tiers page of Claude for Government that selects the seat tier for people joining the organization when none of their directory groups is mapped to a tier. If the marked tier is full when such a person joins, they get no seat. The same holds for a group-mapped tier: a joining user whose mapped tier is full receives no seat. In both cases a free seat on another tier does not change the result.